**Q: I raised `MAX_MCP_OUTPUT_TOKENS` a lot, yet Claude Code still dumps my MCP tool's text results into a file. Why?**

You're probably hitting a second limit, measured in characters. For a call that completes in the foreground, Claude Code saves a successful result with no image content to a file once it's longer than 50,000 characters, whatever its token count. `MAX_MCP_OUTPUT_TOKENS` doesn't change that threshold.

The 50,000-character rule applies to tools that don't declare `anthropic/maxResultSizeChars`, the annotation with which an MCP server sets a tool's own limit for text. If you maintain the server, declaring it raises that tool's threshold, up to 500,000 characters.

A call that Claude Code has moved to a background task takes another route and reports its result through the task notification.